About one year, counted from a final state judgment or from new fact or law, is the rough limitations window for a habeas petition under § 2254. Tolling rules bear on it, and 28 USC § 2244(d) is the provision cited for a student to recompute against. The figure is one row of the federal plausibility table that Anthropic's legal-clinic plugin always loads alongside any state's deadline ranges.